**Claude Opus 4.8: status, identity and limits**

Claude Opus 4.8 is an Anthropic model that was released on May 28, 2026. Its lifecycle status is "Active (legacy)": requests to it still work, but it is no longer the current Opus model. That role belongs to Claude Opus 5.6, and Anthropic suggests that users of Claude Opus 4.8 consider migrating to it. Retirement of Claude Opus 4.8 will come no sooner than May 28, 2027, one year after its release.

On the Claude API, the model is addressed as `claude-opus-4-8`. The same string identifies it on Microsoft Foundry, on Claude Platform on AWS, and on both variants of Claude Models on Google Cloud (Google managed and Anthropic managed). Amazon Bedrock uses prefixed forms of the ID.

The context window of Claude Opus 4.8 holds 1M tokens. A response from the synchronous Messages API can be at most 128K tokens long. Input may consist of text and images, and output is text.

Two dates describe what Claude Opus 4.8 knows, and both are January 2026. One is the training data cutoff. The other is the reliable knowledge cutoff, meaning the date through which a model's knowledge is most extensive and reliable.

Claude Opus 4.8 reasons with adaptive thinking, a mode in which the model itself decides how much to think. The effort parameter steers that decision, and on the Claude API it defaults to `high` for this model. Adaptive thinking is distinct from extended thinking, which is the manual `budget_tokens` mode of earlier models.